**Did the tool run in the API or in my application?**

Position and name in a Claude Managed Agents trace both reveal where a tool ran. A tool span inside the agent's turn was run by the API: the `bash` tool, for instance, shows `gen_ai.tool.name = bash` under the name `anthropic.tool_use bash`. A tool span that follows the turn belongs to a custom tool that the session tool runner in the Anthropic SDK executed. That OpenTelemetry span needs SDK tracing to appear, and its name is `anthropic.custom_tool_use <name>`.